**Q: New to Claude Code, sorry. It says remote managed settings failed to load. What should I actually do about it?**

Start from the cause printed in parentheses in the warning, since it tells you why Claude Code couldn't load your organization's server-managed settings.

- For a network cause, check that this machine can reach `api.anthropic.com`.
- For an authentication cause, check your sign-in by running `/status` inside Claude Code.
- For `no setting in the server response could be applied as written`, ask your administrator to correct the settings on the server.

To see the full diagnostic, run `/status` in your session, or run this command from your shell:

```
claude doctor
```